Suppose a Claude Enterprise script saved an `after_id` cursor from a default, creation-ordered List chats walk across the whole organization, then reused it in an update-ordered request. The Compliance API would reject that request with a 400 error, since each opaque cursor is tied to the sort it was issued under. Time filters follow a matching rule: `created_at.*` bounds belong to the `created_at` sort and `updated_at.*` bounds to the `updated_at` sort. The parameter that selects this sort key is `order_by`, which defaults to `created_at`.